# Banners, tokens and badges: how research preview MCP tunnels differ

A research preview MCP tunnel in claude.ai keeps working, but the way it reaches the current release in Claude Enterprise depends on what it runs. Picking the wrong route can cut it off. The evidence is on the tunnel's page in **Organization settings > Tunnels**, where the banner or token is the deciding signal and the **Beta** badge is not.

## "This is a beta tunnel"

This banner marks a tunnel built on Helm chart 2, an earlier chart, or the research preview's Docker Compose file. No in-place upgrade exists for it. The tunnel is replaced by a new one, set up next to the old install under the name `mcp-tunnel-3`.

Kubernetes adds a hazard here. Chart 3 must not be deployed over a research preview install of chart 2, yet with Argo CD or applied `helm template` output no safeguard prevents the replacement. Compare the install that you name with the earlier versions before deploying.

## "Use connect tokens for this tunnel", or a Beta token

Two starting points share these signs. A tunnel still on a `3.0.0-alpha` release of the chart follows the alpha-release upgrade. A tunnel that was upgraded from alpha and now runs release 3.0.0 or later follows the standard upgrade to a new release.

## Checks that come first

All of these routes start with the research preview upgrade checks: the organization's access, any Tunnels API key used to install, the IP allowlist, and the **Beta token**. On release 3.0.0 or later, don't rotate that token for an upgrade, because rotation disconnects the tunnel clients that use it.